**Injecting audio with the Zoom Video SDK on Linux**

Sending an application's own audio in the Zoom Video SDK for Linux goes through `IZoomVideoSDKAudioSender::Send`, which accepts `data`, `dataLength` and `sampleRate` and reports its result as `ZoomVideoSDKErrors`. The application receives the sender pointer as the argument of `onMicInitialize(IZoomVideoSDKAudioSender* sender)`. Alongside it sit `onMicStartSend()`, `onMicStopSend()` and `onMicUninitialized()`. These four callbacks make up the virtual microphone that the Zoom plugin's reference (anthropics/knowledge-work-plugins) names `IZoomVideoSDKVirtualAudioMic`.

```cpp
virtual ZoomVideoSDKErrors Send(char* data,
                               unsigned int dataLength,
                               int sampleRate) = 0;
```